Asking `claude-opus-5-6` one question from an ordinary, non-async Python script takes a client, a model name, a token limit and a list of messages. The reply is made of content blocks, and the script prints only those whose type is `"text"`. In the Anthropic Python SDK, the call that ties this together is `client.messages.create`:

```python
from anthropic import Anthropic

client = Anthropic()
message = client.messages.create(
    max_tokens=1024,
    messages=[{"role": "user", "content": "Name three rivers in Europe."}],
    model="claude-opus-5-6",
)
for block in message.content:
    if block.type == "text":
        print(block.text)
```